**My Claude Code background session's process stopped, but the background commands it started are still going. How do I stop them, and can I prevent this?**

By default, background shell commands and background subagents carry over to a session's next process when the current one stops or restarts. To end those that have carried over, delete the session.

To change the behavior ahead of time, set `CLAUDE_CODE_DISABLE_BG_EXIT_HANDOFF` to `1`. A session's process then stops the commands it started instead of handing them on.

```bash
export CLAUDE_CODE_DISABLE_BG_EXIT_HANDOFF=1
```

This applies to background sessions managed through agent view, which is in research preview.